A dental practice chain's small software team has waited out the delay after its Claude Enterprise healthcare setting was applied, and the Owner wants to know which switch comes first. The chain handles protected health information and has a Business Associate Agreement with Anthropic.

Under the unified HIPAA configuration the order is fixed. The wait is at least 1 hour after applying. For an organization that had Zero Data Retention for Claude Code, it also lasts until **Cloud features aren't available yet** disappears from the **Data and privacy** page. The Owner then opens **Organization settings > Claude Code** (claude.ai/admin-settings/claude-code) and turns on **Cloud sessions**. **Remote Control** comes second and is optional. It needs cloud sessions on, so it can't be used alone. The Owner should turn on only what the chain's policies allow.